**Why per-group skill usage can add up to more than the organization total**

Per-group rows of skill usage may sum above the figure for the whole organization, because the groups overlap. Someone who held two RBAC groups during one UTC day, even briefly, is attributed to both for that day. This is how the Claude API's `GET /v1/organizations/analytics/skills` behaves for Claude Enterprise organizations (API key scope `read:analytics`) when `group_by[]` is set to `rbac_group_id`: the rows do not divide users into exclusive sets.